**Sorting features by who makes the decision**

Priya is designing a server that connects her company's help desk to Claude, and her whiteboard is a mess. One note says Claude should look things up when it needs to. Another says her own interface needs a list of records. A third says support agents want a one-click routine. She has been treating all three as the same kind of feature.

The Model Context Protocol (MCP) separates them into three core server primitives: tools, resources and prompts. They differ in who is in control. Claude, the model, controls tools. The application controls resources. The user controls prompts.

Priya can label each note by asking who starts the action. The lookup that Claude chooses to make becomes a tool, the list her code fetches becomes a resource, and the routine an agent clicks becomes a prompt.